**Q: The endpoint-security software on my work laptop scans every new binary, and `claude update` used to fail after a few seconds. Did Claude Code ever fix that?**

Claude Code 2.1.162 made an improvement aimed at this situation. Previously, the verification step in `claude update` could fail after 5 seconds while endpoint-security software was still scanning the new binary. From 2.1.162 it waits out the scan instead of failing at that point. The same improvement applies to background service startup, which likewise now waits for endpoint-security scanning of new binaries. Both `claude update` verification and background service startup are covered by that one release.